A graduate student studying lighting in video calls wants the exact values of one spot in a frame, 100 pixels across and 50 down. He used the same index for all three buffers, and the color values made no sense.

The cause is subsampling. Frames from the Zoom Windows Meeting SDK are YUV420 (I420): the Y plane (brightness) has one value per pixel, while U and V (the two color planes) are subsampled 2x2, at half the width and half the height. Their index therefore halves the coordinates and the row width. The raw video capture guide in the Zoom plugin for Claude shows it:

```cpp
int x = 100, y = 50;
unsigned char yValue = yBuffer[y * width + x];
unsigned char uValue = uBuffer[(y/2) * (width/2) + (x/2)];
unsigned char vValue = vBuffer[(y/2) * (width/2) + (x/2)];
```

The three buffers come from `GetYBuffer()`, `GetUBuffer()` and `GetVBuffer()` on the frame, and `width` comes from `GetStreamWidth()`.